**Working with engagements in a Zoom Contact Center App**

For engagement work in a Zoom Contact Center App, there are five names to know: two APIs and three events. Engagement context and engagement status each have an API and a change event, while variable values have a change event. The Zoom plugin for Claude, in Anthropic's knowledge-work-plugins repository, records these names in its Contact Center Web Reference Map:

```
APIs
getEngagementContext
getEngagementStatus

Events
onEngagementContextChange
onEngagementStatusChange
onEngagementVariableValueChange
```